A product manager for a customer support chatbot has a test set that scores model answers. He suspects he is overpaying or waiting too long for replies, and he isn't sure the test set can be trusted either.

Anthropic's "Picking the Right Model" workshop at Code with Claude addresses both worries. Its goal is to show how Claude Code can use a SKILL, the `eval-audit-and-sweep` folder of instructions and reference files, to do two things. First, it audits an existing LLM evaluation suite, or eval, for reliability issues. Second, it sweeps that eval, meaning it runs it across models and inference parameters, specifically extended thinking and effort. The aim of the sweep is to find the configuration with the best quality per dollar and the best quality per second for the manager's particular task.